**Containing an untrusted stdio MCP server**

A stdio Model Context Protocol (MCP) server runs with all of your user privileges, so the way to contain a doubtful one is to launch it inside a container. With the experimental MCP Inspector client `mcpdo`, you put the container command after `--`:

```bash
mcpdo connect @sandboxed -- docker run -i --rm --network none -v "$PWD:/work:ro" <server-image>
```

Change `--network none` and the `-v` mount to fit the server's needs. To avoid a connection called `docker`, give it a name before the `--`, which is the job of `@sandboxed`.